Vendor-check, a skill in Anthropic's Legal Productivity Plugin, names three situations in which it should be used. The first is onboarding or renewing a vendor. The second is needing a consolidated view of what is signed and what is missing, such as a master services agreement (MSA), data processing agreement (DPA) or statement of work (SOW). The third is checking for approaching expirations and for obligations that survive an agreement.